When a user wants Claude to retrieve their PlanetScale Insights data, or to search documentation, two tools cover those needs:

```
planetscale_get_insights
planetscale_search_documentation
```

Insights data is retrieved with the get tool, and documentation lookups are done with the search tool. Both come with the PlanetScale connector, which is listed in the Claude marketplace and provides authenticated access to a user's Postgres and MySQL databases.